`unavailable` is the type of the `resumption` field in `stop_details` when a Resumable Messages (beta) stop on the Claude API has no resumption token for continuing the turn. It applies to stops at `max_tokens`, `server_timeout` and `pause_turn`. The names vary by SDK language. In Java and PHP the containing object is `stopDetails`. In C# and Go the object is `StopDetails` and the field inside it is `Resumption`.